**I maintain a wrapper that swaps between Claude models. Can I hardcode thinking off everywhere to keep responses quick?**

That won't carry across models. Code that turns off thinking, the reasoning step before an answer, fails on a model that always thinks, such as Claude Sonnet 5.6. Even among models that allow it, the `thinking.type` value on the Messages API varies: Claude Haiku 5.5 takes `disabled` and Claude Sonnet 5.5 takes `between_tools`, each at `high` effort or lower.

Low effort is the portable choice. It works on models that permit thinking off and on models that always think, and lowering effort gives faster or cheaper responses. When moving to Claude Sonnet 5.6 from a thinking-off setup, start at `low` effort.